**Q: We want to make a couple of people admins of a Zoom chat channel through the API, and maybe take that back later. How is that done?**

Channel administrators are managed at one account-level path of the Zoom Team Chat API:

```
/chat/users/{userId}/channels/{channelId}/admins
```

POST on that path promotes channel members to administrators, with the operation ID `promoteChannelMembersAsAdmin`. To reverse it, DELETE batch demotes channel administrators (`batchDemoteChannelAdministrators`). GET lists the channel's administrators (`listChannelAdministrators`), which shows who holds the role.

The Team Chat reference in the partner-built Zoom plugin for Claude (anthropics/knowledge-work-plugins) files all three operations under the Chat Channels (Account-level) tag, and the path takes both `{userId}` and `{channelId}`.